**The `tool` field of a `tool_removal` entry**

In the beta Messages API, the `tool` field of a `tool_removal` entry always holds a reference. These entries sit in a `compaction` block's `tool_changes` (compact-2026-09-04 beta) and record tools withdrawn in the summarized messages. The three forms are `tool_reference`, `mcp_tool_reference` and `mcp_toolset_reference`. A `tool_addition` entry accepts those same forms and one more, a `tool_definition` carrying the definition by value. A removal with an illustrative server name:

```json
{"type": "tool_removal", "tool": {"type": "mcp_toolset_reference", "server_name": "inventory"}}
```